An Owner at a school-bus routing company is filling in a shared calendar of credentials that will run out. He has to add the ones for the new connection between claude.ai and the route-planning MCP server.

Both tokens of a Claude Enterprise MCP tunnel get their lifetime from the **Expires in** field when they are created. The setup token, which allows adding or revoking a certificate authority on the tunnel, is short-lived. It expires after 1 day unless the Owner selects 7 days.

The connect token, which a tunnel client connects with, works differently. The Owner enters a name and selects a lifetime under **Expires in**, then copies the token, which is shown once. Its expiry date is the one to record for tracking, so he writes it in the calendar before leaving the page.